Introductory sentences before an answer and retries after a parse failure both add wait time to an application that needs machine-readable replies from Claude. Both go away when the Claude API limits the response to a JSON schema, because the model then returns only the JSON. Prompting for a format is a request, whereas this mechanism is a guarantee of shape, with an extra wait the first time a new schema is used. The schema goes in the `output_config.format` field, and the feature is called structured outputs.